Marcus, a warehouse supervisor, hesitates before linking Claude to his company's shipment-tracking service. His account there sees only his own site's shipments. He wonders whether Claude would see more than he does, whether linking one service links others, and whether he can back out.

Claude's connectors, which are built on the Model Context Protocol (MCP) open standard, leave each user with three controls. First, a person authenticates each connector individually, so Marcus signs in to the tracking connector separately from any other. Second, their permissions mirror their access on the external service, so the connector works within the access that his tracking account already has. Third, they can disconnect at any time. These controls belong to each person who uses the connector, so a colleague's permissions would mirror that colleague's own access.